**Managed scope for Claude Code plugins**

**Managed** is a scope that can appear for plugins on the **Installed** tab of Claude Code's `/plugin` panel. It marks plugins that your organization installed through managed settings. The tab normally offers actions to enable, disable, and uninstall a plugin, but for one at **Managed** scope you can't do any of those three things there.